# Design note: where to host a `url` plugin marketplace for Claude Desktop on 3P

The origin that serves `marketplace.json` determines how much the file itself can control.

**Option A: a public file host.** Claude Desktop classes these hosts and their subdomains as public: `githubusercontent.com`, `github.io`, `gitlab.io`, `bitbucket.io`, `codeberg.page`, `jsdelivr.net`, `unpkg.com`, `pages.dev`, `workers.dev`, `r2.dev`, `netlify.app`, `vercel.app`, `web.app`, `firebaseapp.com`, `cloudfront.net`, `digitaloceanspaces.com`, `amazonaws.com`, `amazonaws.com.cn`, `googleapis.com`, and `core.windows.net`. An `"auto_install"` or `"required"` entry there needs a pin, `manifestSha256`, to install automatically.

**Option B: the origin of your inference gateway or bootstrap server.** Only on these trusted origins does Claude Desktop honor the preferences that `marketplace.json` gives its plugins, and selected plugins install automatically without a pin. The configuration entry stays at `"installationPreference": "available"`. In the catalog, each chosen plugin gets `installationPreference` beside its `name`, set to `"auto_install"` or `"required"`, and its archive gets a `sha256`.

Under option B, new versions reach devices without a configuration change or relaunch. Removing an `"auto_install"` plugin is a lasting choice for the user. A `"required"` plugin can't be removed or turned off, and it returns for users who removed it under an earlier version.

**Risks in option B.** The entry's value can override the catalog. `"auto_install"` or `"required"` on the entry covers every plugin, and under `"by_plugin"` (Claude Desktop 20.3155.0 or later) the entry's level for a plugin replaces the catalog's. An existing unpinned `"auto_install"` or `"required"` entry on such an origin, if the origin isn't on a public host, installs the entire marketplace once a device updates to Claude Desktop 19.9903.0, not just the marked plugins.